**Q: Halfway through a long Claude task I can see it needs more room. Any downside to bumping the task budget right then?**

There is one: changing a task budget mid-task invalidates the prompt cache. Set the budget once, on the first request of the task, and leave it unchanged until the task ends.

That makes the initial sizing the place to do the work. Start from the 99th percentile of per-task token spend measured without a budget, then test up or down across separate runs. The budget is also advisory. The model sees it and paces itself, but is steered by it and not stopped. Task budgets are a beta feature and not every current Claude model supports them.